The evaluator behind Claude Code's `/goal` command, a model that judges whether the completion condition is met, makes no tool calls. Its verdict can rest only on what Claude has already surfaced in the conversation. Take this goal:

```text
/goal all tests in test/auth pass and the lint step is clean
```

The evaluator does not run the tests or the lint step itself, so it judges from whatever results Claude has brought into the conversation.